The host's cloud role is an unsafe way to reach the Files API bucket on a self-hosted Claude Managed Agents server that runs on Docker Compose. Code that runs inside a session could take that role, and with it reach every file in the bucket. For this preview feature, the safe arrangement is a separate credential for the bucket, passed to the server.